**Leaving neighboring functions unannotated**

After a change to one function, the functions around it should look the same as before: no fresh docstrings, no new comments, no added type annotations. In the changed code, a comment is warranted only when the logic does not explain itself. For Claude Opus 4.5 and Claude Opus 4.6, which tend to overengineer, Anthropic expresses this expectation as the Documentation rule in its sample prompt to minimize overengineering.